Having sampled five weak answers from a Claude-powered film-trivia host, a developer considers the baseline review finished. Twelve of the 100 cases scored exactly zero, and he has opened only two of them.

Sampling suits the grading spot-check of lowest-scoring cases, but the `/claude-api hillclimb` workflow triages every zero-scoring baseline case. Each one is classified as a harness error, where the eval machinery failed, or a grader verdict, where the answer was graded zero. The evidence is the per-case error field or the errors sidecar, wherever the runner records failures.

Harness-error cases are excluded from the scored denominator before round 1. If four of his twelve zeros are harness errors, the baseline is scored over 96 cases, and the eight grader verdicts stay in.